While adding a timestamp label to chat messages, a junior developer is tempted to read the current time inside the code that turns agent events into messages. In the assistant-ui × Claude Managed Agents quickstart, that code is `lib/managed-agents/reducer.ts`, and the project's CLAUDE.md says to keep it pure: "no fetch, no React, no clocks."

Two reasons are given. Purity keeps the reducer testable, and `npm test` runs its golden-turn test. Purity also keeps replay identical to live: the app builds a thread both from a session's live stream and from its replayed event log, and both should produce the same messages.

She leaves network calls, React code and clock reads out of the reducer.